A recent graduate in her first warehouse supervisor job has never worked out her own taxes. She doesn't know which details matter, and her main worry is whether she will get money back or have to pay.

The Intuit TurboTax plugin in the Claude marketplace describes a starting point for someone in her position. Its listing says that users begin with a simple tax estimator, which guides them through the information they need. According to the listing, the estimator also shows the refund or the amount owed as the user goes, so she would see the figure along the way.

The listing describes the plugin's estimates as federal tax estimates. She can reach the estimator by selecting "Add to Claude" on the Intuit TurboTax listing.